A security reviewer is looking over a note-reading pipeline and asks a pointed question: what if a referral letter contains text written to make the AI write a file or call out to the network?

In the clinical-note-extract skill, part of the healthcare plugin in Anthropic's anthropics/healthcare repository, the `extract-batch.js` workflow treats note text as untrusted. It runs one `note-extract-worker` agent per note, and that agent has no tools, so the letter's text has nothing to trigger. Each worker follows `references/rules.md`, and the workflow returns one schema-enforced record per note. Workers hand back only what they read: `value`, `span`, `presence`/`temporality`/`experiencer`, `null_reason` and `unit`. They perform no lookups or verification. All checks happen afterwards in the validation step, which runs in the calling session.